**Q: New to this! My Skill has a few helper files plus the SKILL.md. Can I pull them from different folders when I upload to the Claude API, or do they have to be arranged a certain way?**

They need a specific arrangement. When you create a Skill with the Claude API's Create Skill endpoint, `POST /v1/skills`, two rules apply to what you send in the `files[]` form-data parameter. First, every file must be in the same top-level directory, so files from separate top-level folders can't be combined in one upload. Second, the upload must include a SKILL.md file, and that file has to sit at the root of the shared directory instead of in a subfolder. Collect your helper files under one directory, place SKILL.md at its root, and then upload.